A site reliability engineer once added a beta header value to a tunnel certificate's configuration, and the API has since stopped accepting it. He worries that removing it will destroy and re-create the certificate.

Removing it is safe in that respect. In the Anthropic Terraform provider, the `betas` argument of `anthropic_beta_tunnel_certificate` lists extra values for the `anthropic-beta` header, and changing only this list updates the resource in place. That differs from `tunnel_id`, or a different certificate in `ca_certificate_pem`, where a change replaces the resource.

When the API stops accepting a value, the fix has two steps. He corrects the `betas` list, then runs:

```shell
terraform apply -refresh=false
```

The in-place behavior applies when `betas` is the only thing changed.